Resources are the app-controlled primitive of the Model Context Protocol (MCP). The application's code decides when to fetch resource data from an MCP server and how that data is used. Two purposes are typical: serving the user interface and adding context to conversations. In this respect resources differ from tools, which Claude controls, and from prompts, which users trigger.